Viktor, a product manager, has a project full of context that Claude built up over months. His company is moving Claude Desktop from a cloud provider to Claude Enterprise, and he wants that context to end up in his account together with the project.

With memory migration turned on by Anthropic for the organization and **Chat and Cowork unified** on, Claude Desktop can move migrated projects to his Claude account, starting soon after he first opens Claude Enterprise. If his memory setting in Claude Enterprise is on, Claude Desktop 6.6395.0 or later first waits, for up to 30 days, until the memory copy has run. The project's memory, copied notes included, then goes to the account with the project. Earlier releases can move the project before the copy, and its memory then isn't copied. In a HIPAA-ready organization, project memory doesn't go to the account.